The wait tool is what a Messages API request declares in order to use async tools, the feature that lets an application answer a slow tool call right away and deliver the outcome later. Its entry in `tools` has a type and a name and nothing else, and it sits beside the request's custom tools:

```json
{ "type": "wait_20261101", "name": "wait" }
```

Claude calls it when it has nothing else to do or say until a result arrives. Claude Opus 4.8 and newer models support it, and on an older model a request with the wait tool returns a 400 error.